**Lowered `max_tokens`, now every request fails**

*I cut `max_tokens` to 4000 and left my extended thinking budget at 5000. I figured the two numbers were independent. The Claude API says "`max_tokens` must be greater than `thinking.budget_tokens`".*

The two are linked. When interleaving (thinking after tool results, through the `interleaved-thinking-2025-05-14` beta) isn't in effect, a budget that equals or exceeds `max_tokens` gets this 400 `invalid_request_error`. Matching values fail too, because `max_tokens` has to be strictly larger.

You can either raise `max_tokens` above 5000 or bring the budget under 4000. This version takes the second route:

```json
{
  "max_tokens": 4000,
  "thinking": {
    "type": "enabled",
    "budget_tokens": 3000
  }
}
```

When lowering the budget, stay at or above the 1,024 minimum.